**Why an approval can outlast a push to someone else's files**

Picture a pull request that `ana-acme` has approved. The author then pushes changes only to files whose rules name other approvers, so her approval could never have counted for those files. Claude Approvals can go on counting her approval after that push. This behavior covers any push limited to files where the approval couldn't count, and it applies once the policy file, `.claude/approvals.yml`, contains a `reuse` key.